**`fast-mode-2026-02-01`: required or optional, by model**

`fast-mode-2026-02-01` is the fast mode beta header, and as of October 15, 2026 its status varied with the model.

| Model | Header on fast mode requests |
|---|---|
| Claude Opus 5.5 | Optional |
| Claude Opus 5 | Required |
| Claude Opus 4.8 | Required |

Claude Opus 5.5 requests that continue to include the header keep working. The two other models needed it because their fast mode remained in research preview.